**Questions from a Java developer's first day with Claude Managed Agents**

*Which library do I add to the build?*
The Anthropic Java SDK. Its Maven coordinates are groupId `com.anthropic` and artifactId `anthropic-java`. A `pom.xml` entry for version 3.24.0 looks like this:

```xml
<dependency>
    <groupId>com.anthropic</groupId>
    <artifactId>anthropic-java</artifactId>
    <version>3.24.0</version>
</dependency>
```

*How do I get a client object?*
Call the static `fromEnv()` method on `AnthropicOkHttpClient`. This is the default initialization and the preferred one for local development.

```java
import com.anthropic.client.okhttp.AnthropicOkHttpClient;

var client = AnthropicOkHttpClient.fromEnv();
```

*That call takes no key. Where do credentials come from?*
They are resolved from the environment. `fromEnv()` can use `ANTHROPIC_API_KEY`, or `ANTHROPIC_AUTH_TOKEN`, or a profile created by running `ant auth login` with the Anthropic CLI, `ant`.

*Can I paste my API key into the class while I experiment?*
No. A key should not be hardcoded. Provide one of the three credentials above and let `fromEnv()` find it.

*Where are agents and sessions on the client?*
One level down. Managed Agents resources live in the SDK's beta namespace, so each call starts with `client.beta()`:

- `client.beta().agents()` for agents
- `client.beta().sessions()` for sessions
- `client.beta().environments()` for environments

*What if I need a method whose Java name I have not seen?*
Look it up in the Java SDK repository or the documentation. Names should not be extrapolated from cURL request shapes or from the SDK of another language.